**Q: Just confirming: the positioning map in the competitive-brief skill is a 2x2 grid, and the axes depend on my market?**

Correct on both points. The Positioning Map in the competitive-brief skill, from the marketing plugin in Anthropic's knowledge-work-plugins repository, plots competitors on a 2x2 matrix using the two most important dimensions for your market. The skill lists common axis pairs, including Price vs. Capability and Point Solution vs. Platform. Once the competitors are placed, the goal is to identify which quadrant is underserved or where your differentiation is strongest. The map is part of the skill's positioning strategy material and follows its Positioning Statement Framework.